**First running result left untouched after a dropped response**

The first running result of an async tool call on the Claude API is not a place for output. It can still be sitting in the last `user` message when the application has left Claude's response out of `messages`. If more output arrives then and the work is still running, the application doesn't edit the block and doesn't send the output yet. It keeps waiting and includes the output in the call's final result. To get it to Claude sooner, it sends the request again and delivers the output as a late result after Claude's response.